A conversation already in progress is the harder place to roll out some Claude Opus 5.6 migration edits, because you might have to drop the blocks that fail. Fresh conversations are where those edits belong. The edits in question are any that touch the `system` or `tools` field of a Messages API request. In the C# and Go SDKs these fields are named `System` and `Tools`, and the Ruby SDK names the first one `system_`.